**Finish setup** leads Admin API users to their prefilled setup file for Enterprise Frontier Safeguards (beta) customer-owned storage on Amazon S3. After the bucket is registered through the Admin API, an Organization Admin does the following in the Claude Console:

1. Open the Data retention page.
2. Select **Organization** at the top.
3. Click **Finish setup** beside the registered bucket.
4. Stop at **Create in AWS**.

The file and commands there have your values filled in. You can run the file, or create the same resources another way as long as they match it.